**The versatility test in "Testing the edges"**

The versatility test is the first of three tests in "Testing the edges," an exercise in Claude Academy's AI Fluency for K-12 Educators course. The educator asks Claude to explain a topic they know cold in three ways within one response: for a 2nd grader, for a 7th grader and for a new teacher. They then judge whether the audience shifts landed. Finally, they push Claude on the part of the topic that is trickiest to explain.